The Analytics API, which provides programmatic access to a Claude Enterprise organization's usage metrics, doesn't appear at all on the Organization settings > API page for Owners or Admins. This is expected behavior and not a permissions error. An Owner or Admin who needs the API should ask the organization's Primary Owner to enable it and to create the key.